Your Claude-powered app's eval score leaps far beyond anything the latest edit could plausibly explain. Under `/claude-api hillclimb`, the workflow of repeated change-and-re-run rounds, the working assumption is that the measurement is broken, and only a cross-check done by hand can lift that assumption. Phantom breakthroughs of this kind come from mistakes in rolling up per-case values, such as summing where a mean was intended, which are known as aggregation mixups.